A user who wants to see each browser action and pick Allow or Deny before Claude carries it out should set Claude in Chrome to "Manually approve" (Manual). People who remember the label "Ask before acting" will find that this is the same mode under a newer name. How Claude checks in is not identical everywhere, because the classic side panel and the Cowork side panel handle these approvals in different ways.